**We reach Claude through our cloud platform using AWS principals. When I break usage down by who made the request, will those identities appear, and how do I tell them from people?**

They appear under the `actor` dimension of the Usage and Cost Analytics API (beta). With `group_by[]=actor`, each row's `actor` is an object, and its `type` field states the kind of identity. There are four kinds: a user, a service account, a federated cloud identity, or an API key. The federated kind is your case, covering an AWS or Google Cloud principal for organizations that access Claude through their cloud platform. The API key is the actor only when none of the other three is behind the request. Handle `actor: null` too, which marks usage that can't be attributed to any identity.